**I want zero data retention on Amazon Bedrock. Do I begin by linking the AWS account in Anthropic's Verification Portal?**

For zero data retention (ZDR) or Enterprise Frontier Safeguards (EFS) on Amazon Bedrock, the link between the cloud account and your Anthropic organization is started from AWS. Which path you take depends on what you're after:

- For EFS, follow the procedure "Enterprise Frontier Safeguards on Amazon Bedrock."
- For ZDR that you offer your end customers, follow the separate procedure "Set up ZDR for your end customers."
- For ZDR for your company's own use, ask your Anthropic account team how to start.

So first decide whether the ZDR is for your customers or for your own company, because only the customer case has that setup procedure.